The Tella connector, which brings a library from the video tool Tella into Claude, includes tools for creation, organization and sharing. Its creation and library tools include `create_video`, `create_source` and `add_library_item`. Playlist tools include `create_playlist`, `delete_playlist`, `create_playlist_group`, `delete_playlist_group` and `add_video_to_playlist`. Tags are covered by `create_tag`, `delete_tag` and `add_video_tag`, while sharing is covered by `add_collaborator_to_video`.